**Q: I gather a Zapier bridge isn't real-time and bills by volume. Is that right, and is there anything else?**

Both points are right, and they are two of four limits the Claude for Manufacturing plugin's access ladder says to state before building a Tier 5 Zapier or iPaaS bridge. A paid plan is required with per-task pricing, so cost scales with volume. Polling means latency of minutes, not real-time. Only the triggers and actions the connector exposes are available, usually a fraction of the underlying API. Finally, another vendor sits in the data path, which in regulated manufacturing (aerospace, medical, defense) is a security and data-processing question the customer's IT has to sign off on.